**Decision guide: plugin, plain prompt, or your own skill for retro prep in Claude Cowork**

Claude Cowork offers three ways to produce a sprint retro and an on-call handoff. The choice depends on what is available to you and how much of your team's practice you want built in.

**Use the Engineering plugin when it is available.** The plugin bundles skills for postmortems, design docs, on-call handoffs and cost reviews. Its `/tech-debt` and `/standup` skills arrive already structured to read a closed cycle and a window of channel messages, and to sort the output into discussion themes versus operational watch-fors.

**Use a plain prompt when the plugin isn't available yet.** If your admin manages plugins and Engineering hasn't been made available, skip it. A prompt that asks for the retro and a separate handoff works without the plugin, so there is no need to wait.

**Customize or save a skill when you want your own standards applied.** A plugin skill is a starting point. You can adjust it with your practices and expertise, or save what you have done in a task as a skill of your own. After a few minutes of conversation it runs with your standards from then on:

```
Make what we've done in this task so far into a skill, or edit the /tech-debt skill with my feedback.
```

**Whichever route you take, decide which tools to connect.** Claude works directly with a system, such as Linear or Slack, through a connector. You add one connector for each tool you want Claude to use, and the permissions and access stay under your control.